When Claude works with the 3-statement-model skill and the user has not asked for a particular calculation method, it is told to fall back on a fixed set of formulas covering items such as margins, credit metrics, working capital and debt schedules. A user who specifies something different overrides that default. The file holding these formulas is `formulas.md`, a reference belonging to the 3-statement-model skill of the model-builder agent plugin, published by Anthropic in the anthropics/financial-services repository on GitHub.